Reducing teacher burnout, enabling personalized learning experiences and increasing capacity in K-12 education are stated aims of one Claude customer, which intends to pursue them through education-specific AI implementations. To give districts clear pathways for responsible AI adoption, the company is creating shareable implementation models based on real educational data, John Kennedy said in Anthropic's case study. Kennedy is the former founder and CEO of Mesa, and the company he was describing is Panorama, which acquired Mesa in 2023.